**Q: If I give a Claude agent three tools, won't it run through all three on every request?**

Not in the datetime example from Claude Academy's course on Claude with Google Cloud's Vertex AI. The agent there has `get_current_datetime` (current date and time), `add_duration_to_datetime` (adds time to a date) and `set_reminder` (creates a reminder), and Claude calls only what each request needs:

- "What's the time?" uses `get_current_datetime` alone.
- "What day of the week is it in 11 days?" uses `get_current_datetime`, then `add_duration_to_datetime`.
- "Set a reminder to go to the gym next Wednesday" uses all three in sequence, ending with `set_reminder`.
- A reminder for March 21, 2030 at 8AM uses only `set_reminder`, since the time is already stated.